**Q: Can I count Cowork scheduled task runs by counting remote sessions in the Claude Compliance API, one session per run?**

That count would be unreliable, because a cloud run can either start a new session or continue an existing one. When a run continues a session, no new entry is created for it in `GET /v1/compliance/apps/sessions/remote`. The session's `created_at` still reports when the session began, not when the later run took place. Its `scheduled_task_id`, the ID of the task whose run started the session, isn't changed by the continuing run either. Neither field tells you when such a run happened. These cloud session endpoints are available only to Claude Enterprise organizations, and some product coverage is in beta.